**Which model answers in a Claude Tag channel**

Claude runs on the product's default model in a Slack channel unless some Claude Tag settings level, the channel or its workspace for example, names another. A caller can name one by model identifier or by model line, provided the organization is entitled to it for Claude Tag and the string is between 1 and 128 characters. Sending null removes a stored choice. In the Claude API's beta Set Up Slack Channel request, this choice is the `model` field of `settings`.